**What address can a connector give Claude for a file?**

To transfer a file with a connector, Claude needs an `https` address on port 443 whose host name resolves to public IPv4 addresses and presents a certificate from a public certificate authority. Two TLS setups are allowed: TLS 1.3, and TLS 1.2 with an ECDHE suite using either AES-GCM or ChaCha20-Poly1305. A host on your own domain is preferred. Your MCP server passes this address in an object that covers one file. The experimental File Uploads and Downloads extension (`io.modelcontextprotocol/files`) calls that object a target, and these rules apply to upload targets and download targets alike.